Interactive OAuth login, API keys and Workload Identity Federation (WIF) make up the credential options for authenticating to Claude Platform, and each one suits different cases. Configuration details are set out in the WIF reference, which covers three subjects: the credential precedence order, the schema of the profile configuration file, and the layout of the configuration directory.